Setup and runtime are the two phases of the intended Claude Managed Agents pattern. Setup happens once: it runs `agents.create()` and stores the resulting `agent_id` in config, env or a database. Runtime happens on every invocation: it calls `sessions.create()` and points the `agent` argument at the stored ID. In outline:

```
setup (once):               agents.create() -> store agent_id
runtime (every invocation): sessions.create(agent={type:..., id: ID})
```

The agent is the persisted configuration, and each session is a stateful interaction with it that produces an event stream.